**Q: I believed the outcome of a dynamic workflow run always arrives as a reply from the agent. Is that safe to rely on in Claude Managed Agents once the session has been interrupted?**

No. When a run ends, the agent normally takes a turn on the notice that it ended, and that turn is where a reply would come from. After a `user.interrupt`, that turn might not come at all.

The event is the dependable part: in Managed Agents (beta), a run that ends after the interrupt still sends `workflow_run.status_ended`. From there you have two options. Read the run's `result` yourself if your code just needs the outcome, or send a `user.message` if you want the agent to respond. That message returns 400 while the session is `idle` with `budget_reached`.